**Q: `error_type` is too coarse. Anything more detailed on failed MCP token exchanges?**

Yes, `error_subtype`. On the `mcp_server_managed_auth_token_exchanged` activity returned by the Compliance API's `GET /v1/compliance/activities`, this optional field classifies an enterprise managed authorization (auto-connect) failure more specifically, when that detail is available. What it holds depends on the kind of failure:

- Authorization-server rejection: the OAuth error code that the server returned, for example "invalid_grant".
- Identity-provider rejection: the error code that the identity provider returned.
- Refused identity assertion: a reason code.

An excerpt of such an activity:

```json
{
  "type": "mcp_server_managed_auth_token_exchanged",
  "outcome": "failure",
  "error_type": "authorization_server_rejected",
  "error_subtype": "invalid_grant"
}
```

Values may be added over time. Treat one you don't recognize as a generic failure.